**How to map a claim element with the litigation-legal `/claim-chart` skill**

Step 3 (Map) of the patent workflow in the `/claim-chart` skill, part of Anthropic's litigation-legal plugin in the anthropics/claude-for-legal repository, gives Claude five actions. They are repeated for each claim element and for each target, such as an accused product or a prior art reference.

1. **Find evidence.** For an accused product, look to documentation, manuals, data sheets, source code, teardowns, deposition testimony and expert reports. For prior art, give a pin cite (a pointer to the exact location): column and line for a US patent, paragraph for a published application, and page or figure for non-patent literature (NPL).
2. **Quote it verbatim.** The quotation must match character for character, with no paraphrase. Cut at sentence boundaries and mark any elision.
3. **Characterize the mapping.** Choose the label that describes how the evidence relates to the element, for example `literal` when the claim language reads on the accused feature.
4. **Assign a state to the cell.** Examples include `mapped`, `partial` and `not-found`.
5. **Flag open questions.** Use the form "This maps if [X]. Need [teardown / source code / deposition / expert] to confirm."

One rule governs the whole step. Under the heading "No silent supplement", the skill says that thin documentation leads to a `needs-evidence` mark. Claude is told not to extrapolate from similar products. If a manual is silent on a claimed feature, the behavior of a sibling product does not fill the cell. The cell is marked `needs-evidence`, and the open question names the teardown, source code, deposition or expert that would settle it.

The finished chart is a draft for attorney review, as is every output of the plugin.